`programs.efs.status` gives a platform three reasons to stop zero data retention (ZDR) for an end customer whose user profile it marked as eligible. The first is a status of `rejected`. The second is `pending` following an earlier `active`. The third is `active` combined with a `data_retention_exemption` feature that remains `inactive` for more than a few minutes. In each case, the platform moves that customer's Claude requests for models under its ZDR terms to 30-day retention.